To get a scored list of companies that resemble an existing customer, a Claude user can hand over a single customer website. Enrichley's marketplace listing says its plugin works out what that customer's business actually does before searching for and scoring similar companies, which it describes as reaching past keyword filters and broad industry labels. Enrichley calls this feature Company Lookalike.